**I'm pretty new to all this and I keep seeing "real-time collaboration" mentioned as a perk of MCP notifications. What does that actually get me as someone building an AI app?**

It means your application can be responsive and adapt when its context changes. In the Model Context Protocol (MCP), a notification is a message from server to client that expects no reply, and the server decides when to send one based on changes in its internal state. Suppose a server gains new functionality while a user is working. A client that subscribed through `subscriptions/listen` (protocol version 2026-07-28) can be told about it, fetch the updated tool list, and let the application adjust. Two conditions apply: change notifications are opt-in, and delivery is best effort, so polling should remain part of your design.